**`connector_unavailable` (HTTP 400)**

`connector_unavailable` is returned with HTTP status 400 by the Admin API's Approve Connector Request endpoint when the connector cannot be enabled for the organization at all, whether through the API or in claude.ai. For example, the connector directory may no longer list it, or may not offer it to the organization. The right response is to deny the Connector Request so that the members waiting on it are answered. The endpoint is part of the beta Connectors API, available to Claude Enterprise organizations only, and not to Claude Console organizations or organizations with HIPAA readiness enabled.